**Q: We're thinking of adding Sales Pipeline for GoHighLevel to Claude, and maybe another MakeBox plugin for GoHighLevel later on. A colleague told me we'd only need a single MakeBox plan for both. Is she right?**

Yes, going by the plugin's listing in the Claude plugin marketplace. The Sales Pipeline for GoHighLevel listing states: "One MakeBox plan covers all the tools and all MakeBox plugins for GoHighLevel." The tools in question are the MakeBox tools for GoHighLevel, which the listing counts at more than 700 actions. By that statement, a second MakeBox plugin for GoHighLevel falls under the same plan as the first.